Leads, called Facilitators in an interest group, head the groups of the Model Context Protocol (MCP) project, and each group has one or more of them. A Lead or Facilitator must hold at least Member status, a project-wide role, and show sustained engagement with the group's scope. They must be able to facilitate across organizations, represent several perspectives fairly, and commit to running the group's operations. For a working group Lead, that commitment means 2 to 3 hours a week.